**Q: Every time a refusal gets rerouted to our backup Claude model, we pay to cache the whole chat again. Does Claude Platform offer anything for that?**

Yes, the feature is called fallback credit. It's in beta on the Messages API, behind `fallback-credit-2026-07-01`, which goes on both the first request and the retry. Its purpose is to make retrying a refused request on another model cheaper, so you don't pay the cache write price for the same conversation twice.

The mechanism is a token. A refusal returns it in `stop_details`, and you send it along with the retry. That retry is then billed as if the conversation had lived on the fallback model from the beginning. Some refusals come without a token, so check for one first.